# Decision guide: block `bypassPermissions` mode, or skip its dialog?

In Claude Code's `bypassPermissions` mode, everything runs without asking, although `deny` rules still block. Two settings keys relate to it, and they pull in opposite directions.

**To make the mode unavailable, use `permissions.disableBypassPermissionsMode`.** It accepts a single value, the string `"disable"`, and is unset by default.

```json
{
  "permissions": {
    "disableBypassPermissionsMode": "disable"
  }
}
```

User, project, local and managed settings can all hold it, though organizations typically place it in managed settings to enforce policy. While it is set, `--dangerously-skip-permissions` has no effect. Claude Code ignores the flag and opens the session in a different permission mode, for example the one named in `permissions.defaultMode`.

**To keep the mode but drop its confirmation, use `skipDangerousModePermissionPrompt`.** Claude Code shows a dialog before a session enters `bypassPermissions` mode, whether the mode was requested by `--dangerously-skip-permissions` or by `defaultMode: "bypassPermissions"`. This Boolean removes it:

```json
{
  "skipDangerousModePermissionPrompt": true
}
```

You may already have the key, because accepting the dialog once makes Claude Code write `true` to your user settings.

| Question | `skipDangerousModePermissionPrompt` |
| :- | :- |
| Where does it count? | User, local or managed settings, and files passed with `--settings` |
| What about background sessions? | Only user and managed settings count |
| Can an untrusted repository set it for you? | No |
| What is the default? | Unset, so the dialog appears |
| What does `false` do? | The same as unset: the dialog appears unless another of those files sets `true` |